**TypeScript: how do I loop over every member of my Anthropic organization?**

Call the Admin API's member list and consume it with `for await`. The Admin API is the part of Claude Platform that manages the organization (members, invites, workspaces, keys), and the TypeScript SDK exposes it under `client.beta.organization` in releases from August 26, 2026 on.

```typescript
for await (const user of client.beta.organization.users.list({ limit: 10 })) {
  console.log(user);
}
```

Parameters go in an object literal, here `{ limit: 10 }`. The `for await` loop auto-pages: when one page of members runs out, the SDK requests the next one, so you write no cursor handling yourself. The default client picks up its credential from the environment, for example an Admin API key (`sk-ant-admin...`) in `ANTHROPIC_API_KEY`.